Cost, risk and specialist shortages led customers to defer modernization projects for years. According to Anthropic's case study of LG CNS, working with Claude made that category of project viable. Speed was therefore only part of the return on investment from the company's Claude Code migration; the ROI lay in making "a previously difficult-to-start project possible." Those words are from Hyosup Bae, who leads the LG CNS Build Center.